**Q: What are `settings-hipaa.json` and `managed-mcp-hipaa.json` in the Claude Code settings examples for?**

A: They are for an organization that has the HIPAA configuration applied. The two files, found among the settings examples in the anthropics/claude-code repository, form a fuller `managed-settings.json` and `managed-mcp.json` pair. According to the `examples/settings` README, the pair includes sandboxing, a network allowlist, credential protections and local data retention. A third file, `README-hipaa.md`, explains each choice made in the pair and what to edit before deploying.